**Only 20 models come back from `GET /v1/models`. How do I get page 2?**

The Claude API's beta List Models endpoint pages with cursors, meaning object IDs that mark a position in the list. Twenty is the default for the optional `limit` query parameter, which accepts values from 1 to 1000.

To move forward, pass an object ID as `after_id` and you receive the page immediately after that object. To move back, pass an ID as `before_id` and you receive the page immediately before it. The response supplies suitable cursors: `last_id` works as the next `after_id`, `first_id` works as `before_id`, and `has_more` says whether more results exist in the direction you requested.

```bash
curl "https://api.anthropic.com/v1/models?limit=100&after_id=$LAST_ID" \
    -H 'anthropic-version: 2026-10-21' \
    -H "Authorization: Bearer $ANTHROPIC_API_KEY"
```